`agent.custom_tool_use` events mark the only tool handling left to your code in Claude Managed Agents (beta). They concern custom tools. Built-in tools need no handling, because they run automatically in the session's sandbox. A Messages API agent loop has no such split: there you iterate over the `tool_use` content blocks in a response, run each tool, and send `tool_result` messages on the next pass.